**Claude Opus 5 in brief: target work and prompt carryover**

Anthropic designed Claude Opus 5 for two kinds of work: complex agentic coding and enterprise tasks. Its particular strength is long-horizon agentic work, meaning tasks in which the model acts over many steps before it reaches a result. Prompts written for Claude Opus 4.8 perform well on Claude Opus 5 out of the box. Some behaviors still commonly need tuning, such as response length and how much the model narrates while working.